**Which Claude API features pair with PDF support?**

*I've got single PDF questions working. Next up are repeat queries on the same file, a big backlog of documents, and pulling out values to feed my own functions. Does PDF input work with anything that helps there?*

Yes, each of those needs maps to a feature that combines with PDF support:

- **Repeat queries:** prompt caching improves performance when the same document is analyzed repeatedly.
- **The backlog:** batch processing through the Message Batches API handles documents at high volume, with many PDFs in one request.
- **Values for your functions:** tool use lets Claude extract specific information from documents and supply it as tool inputs.